Two founders are stuck on the same problem for different reasons. Lena wants a nightly agent that files bug reports while she sleeps. Tomás wants to sit at his terminal and watch how his agent decides when to book a meeting. Neither has the real integration connected yet.

Anthropic's launch-your-agent skill, a Claude Code skill for building on Claude Managed Agents, defines two styles of mock connector, and each founder fits one.

The outbox mock is the default. The agent writes each action it would take to a file, and this works unattended and on deployments, which suits Lena's nightly run.

The custom-tool mock is for when the founder wants to feel the interaction live. The agent calls a stand-in tool and the call is answered in-session with a stubbed result, which suits Tomás. It is not suitable for unattended schedules like Lena's.